**Q: Any way to tell from the Claude API side whether spans are reaching my collector?**

Look at `delivery_health` on the `BetaTelemetryDestination` object, which represents an OpenTelemetry destination in the Claude API's beta organization endpoints and is what `POST /v1/organizations/telemetry_destinations` returns. The field holds the most recent delivery results for that destination, and its `traces` field reports the most recent results of the deliveries of spans.

Don't use `updated_at` for this purpose. That timestamp marks the last change to the destination's configuration or state, and changes to `delivery_health` don't change it. It also helps to check `state`, because a destination that is `disabled` receives no deliveries and its `reason` shows whether a caller or the API disabled it.